**Do old sessions still need the previous sandbox image?**

*Question:* I thought every session would switch to the new sandbox image once self-hosted Claude Managed Agents is upgraded on Kubernetes. Our registry cleanup job would then remove the previous one. Is that safe?

*Answer:* No. Some existing sessions keep using the old sandbox image after the upgrade, so it has to remain in your registry. Exclude it from the cleanup job. The new images go in alongside it: build and push them from the new release's archive, and tag them with that archive's release number, such as 0.20.0. Do this before the maintenance window. You have a second reason to hold on to the previous images, which is that a rollback relies on the old archive, images and settings being available.